**Q: Upside and downside cases: does returns-analysis do them?**

It does, in step four of its workflow. The returns-analysis skill, which belongs to the valuation-reviewer plugin in Anthropic's anthropics/financial-services repository, builds three scenarios for a private equity deal, named Bull, Base and Bear. They sit as columns in one table, and each shows the same six rows: revenue CAGR (compound annual growth rate), exit EBITDA margin, exit multiple, exit EBITDA, MOIC (multiple on invested capital) and IRR (internal rate of return). A scenario summary is then included in the Excel workbook that the skill produces as its output.